**`Couldn't restore N files: the backup is missing or the file can't be written`**

Claude Code prints `Couldn't restore N files: the backup is missing or the file can't be written` when a restore fails for some files, with `N` standing for how many. The message names two possible causes: no backup is available, or the file is not writable. Recovery takes two steps in order. First make the failed files writable, and then restore them from version control.